**We validated our eval before we started tuning. So the grader can't be the problem now, right?**

It still can. Proving an eval trustworthy at the start of hill-climbing (iteratively changing a Claude-powered app and rerunning the eval) doesn't rule out mid-run grader drift. Two typical causes are a rubric that is subtly wrong for one feature and a canonical answer, meaning the reference answer a case is graded against, that has gone stale.

Drift of this kind is easy to miss if you only watch for suspicious spikes. It doesn't appear as an implausible jump in the score. Its symptom is a feature that won't move no matter what content you add for it, so a stubbornly flat feature is a reason to suspect the grading.